**One teacher document, three student documents, optional landscape**

A wide handout in Anthropic's k12-lesson-differentiation skill is requested by adding `"orientation": "landscape"` to a document; with no such field the page is portrait. Design pages follow that orientation, whereas the Word renderer disregards it. The field sits on a document entry, of which there are four: one for the `teacher` audience, with id `teacher_plan`, and three for the `student` audience, with ids `worksheet_group_a`, `worksheet_group_b` and `worksheet_group_c`. Together they form the `documents` array of `differentiation.json`.